"Does it really matter whether I make one big function or twenty small ones?" asks a backend developer connecting his company's ticketing system to Claude. The `build-mcp-server` skill in the mcp-server-dev plugin answers that it does. Every MCP (Model Context Protocol) server exposes tools, the operations Claude can call, and the skill says how they are carved up matters more than most people expect, because tool schemas land directly in Claude's context window. That is why the skill devotes a whole phase to choosing a tool-design pattern. It offers one tool per action when there are fewer than about 15 operations, and a search + execute pair for dozens to hundreds, with further schema guidance in `references/tool-design.md`.